**Q: How do I tell the Claude API which document to store in its cache? I'm looking for something like a "save this policy under a name" call.**

Prompt caching in the Claude API doesn't work by naming what to store. You mark a stopping point instead, by adding a `cache_control` field to one block of the request. The API caches everything from the very start of the request up to and including that marked block. This cached stretch of text is called the prefix. When a later request begins with exactly the same prefix, the API reads it from the cache and doesn't process it as new input. If your instructions come first and the policy second, marking the policy caches both.